**Preventing overlapping labels in an html-plan state diagram**

Labels in an html-plan state diagram start to overlap as soon as arrows cross, if the layout has been left automatic. Authors take control of positions by writing a small grid in the `doc-machine` block's text, with state names between `|` characters, arranged like ASCII art. For a message lifecycle the first row carries the main path from scheduled to sent, and the exits sit underneath:

```
| scheduled | sending | sent |
| cancelled | failed | . |
```

The general shape of one such row is `| a | b | . |`.